`delete` on `client.beta().environments()` comes with a precondition in Claude Managed Agents (beta): the environment can be deleted only if no sessions reference it. A session references an environment when it was created with that environment's ID in `environmentId`. The Anthropic Java SDK method takes the environment ID as its argument. For an environment that sessions still use, `archive` is available: it makes the environment read-only and lets existing sessions continue.

```java
// Only if no sessions reference it
client.beta().environments().delete(environment.id());
```